**Rolling out per-user tracing across several languages. What does each Anthropic SDK need before `user.id` appears on Claude API spans?**

The ID travels as baggage, meaning key-value pairs in the W3C `baggage` header, so the OpenTelemetry setup decides whether it arrives:

- **C#:** no need to register the baggage propagator.
- **TypeScript:** register the W3C baggage propagator and also a context manager.
- **Every other SDK:** register the W3C baggage propagator with OpenTelemetry.

Two conditions can still leave the attribute empty after correct setup. The Claude API drops an ID that has an email address in it, so use opaque identifiers. The API also doesn't set `user.id` when your organization has a HIPAA or FERPA data-handling restriction with Anthropic.